**Troubleshooting: an Excel workbook referenced in a Claude `document` block**

**Situation.** You want Claude to work with `inventory.xlsx`, and your Messages API request points a `document` content block at the file's Files API ID.

**Cause.** The `document` block is meant for PDFs and plain text. Formats such as .xlsx and .docx are not supported there.

**Fix 1, when Claude should read the contents.** Convert the workbook to plain text and put that text straight into the message. With the Python SDK and `claude-opus-5-6`:

```python
client = anthropic.Anthropic()

with open("inventory.txt") as f:
    text_content = f.read()

response = client.messages.create(
    model="claude-opus-5-6",
    max_tokens=1024,
    messages=[
        {
            "role": "user",
            "content": [
                {
                    "type": "text",
                    "text": f"Inventory listing:\n\n{text_content}\n\nSummarize it.",
                }
            ],
        }
    ],
)
```

If your export is a .csv, it counts as plain text already. You can read it in as above, or upload it through the Files API with an explicit `text/plain` content type, the type that `document` blocks accept.

**Fix 2, when Claude should analyze the data.** Reading a dataset as text is different from analyzing it. For analysis, upload the dataset through the Files API for the code execution tool and reference it with a `container_upload` block:

```json
{
  "type": "container_upload",
  "file_id": "file_011CNha8iCJcU1wXNR6q4V8w"
}
```

**Check after switching blocks.** Changing only the `type` value of your old `document` block leaves the wrong shape behind. `document` and `image` blocks nest the ID inside a `source` object, while `container_upload` has no `source` and carries `file_id` directly on the block.